Request params in the Model Context Protocol (MCP) 2026-07-28 schema can take a shape that holds an `inputResponses` value (typed `InputResponses`) and a `requestState` string, either of which may be left out. The `_meta` field cannot be left out: it is a `RequestMetaObject` that this shape inherits from `RequestParams`. The interface combining these three fields is `InputResponseRequestParams`.

```typescript
interface InputResponseRequestParams {
  _meta: RequestMetaObject;         // required, inherited from RequestParams
  inputResponses?: InputResponses;  // optional
  requestState?: string;            // optional
}
```